# Three request parameters with three jobs: time filter, page token, page size

A program that polls Anthropic's Safety Cases API (in beta, part of the Compliance API) reads two lists. Safety Cases are flagged activity that Anthropic asks an organization to review, and Safety Notices are Anthropic's messages about those cases or the organization. Three parameters control how much of a list comes back, and they are easily confused.

**The time filter connects one run to the next.** For Safety Cases it is `updated_at[gte]`: omit it on the first run, then send the largest `updated_at` seen so far. Safety Notices never change and have neither `updated_at` nor `order_by`, so `GET /v1/compliance/review/notices` takes `created_at[gte]` with `order=asc`, and the value to save is the largest `created_at`.

**The page token connects one page to the next.** Each response has `next_page`, which goes back as `page`. Only `next_page: null` ends a list, for both resources, because a page may hold few items or none while more remain. The token belongs to a single list result. Sent with different filters or a different order, it is refused with a 400 error, so it shouldn't be saved for a later run.

**The page size limits one response.** In the Python SDK, iteration handles the token:

```python
import os
import anthropic

client = anthropic.Anthropic(api_key=os.environ["ANTHROPIC_ADMIN_KEY"])

cases = client.beta.compliance.review.cases.list(
    updated_at_gte="2026-11-23T18:15:34Z",
    order_by="updated_at",
    order="asc",
    limit=100,
)

for case in cases:
    print(case.id, case.status.type, case.updated_at)
```

If 250 Safety Cases match, the loop prints all 250, since it requests further pages as needed and `limit=100` applies per page.

`ANTHROPIC_ADMIN_KEY` holds a Console Admin API key created while the API was available to the organization. On Claude Platform on AWS or Claude Models on Google Cloud (Anthropic managed), substitute that platform's credentials and base URL.